**I'm new to this. Which details do I need to gather to hook an Azure Key Vault key up to our Claude API organization?**

Collect three values from Azure, then send them to `POST /v1/organizations/external_keys` inside `provider_config` along with `type: "azure"`. The required fields are:

- `key_name`: the name of the key within the vault.
- `tenant_id`: the Azure AD tenant ID.
- `vault_uri`: the Key Vault data-plane URI.

The `vault_uri` takes one of two forms, `https://{vault-name}.vault.azure.net` or `https://{hsm-name}.managedhsm.azure.net`. A fifth field, `client_id`, is optional and is meant only for a single-tenant app registration in the customer's directory. Without it, Anthropic's multitenant app is used.